Amara, a platform architect, is drafting a plan for how her group's organizations will receive signed event deliveries from Anthropic and rotate the secrets behind them. Before committing engineers, she wants to know which organizations are eligible and how mature the capability is.

The feature is organization webhook endpoints in the Claude API, and two conditions belong in her plan. First, it is in beta. Calls such as `POST /v1/organizations/webhooks/{webhook_endpoint_id}/regenerate_signing_secret`, which replaces an endpoint's signing secret, require the header `anthropic-beta: webhooks-2026-10-07`. Second, it is not available to organizations with HIPAA readiness enabled, so Amara should check that setting on each organization and leave any that has it enabled out of the design.

For the remaining organizations, Anthropic turns organization webhook endpoints on one organization at a time. Until an organization's turn comes, its requests return `404`.